**Q: I'm new to this. How do I check that my Agent Skill activates at the right times, and how many test prompts is enough?**

Build a set of eval queries. These are realistic user prompts, and each one carries a label saying whether it should or shouldn't trigger your skill. Together they let you test the skill's `description`, the `SKILL.md` field agents mainly use to decide whether to load the skill.

Aim for about 20 queries, split into 8-10 that should trigger the skill and 8-10 that shouldn't. Both halves have a job. The should-trigger group tests whether the description captures the skill's scope. The should-not-trigger group helps expose an over-broad description that activates the skill when it isn't wanted.